**Somewhere to run the code Claude writes**

A small firm sells energy-usage reports to building managers. Claude writes analysis scripts for each meter export, and the firm's only backend developer maintains a set of throwaway containers to run them. He spends more time on the containers than on the reports.

When an agent is built as a loop on the Messages API, provisioning a sandbox for agent-generated code is the developer's job. In Claude Managed Agents (beta), the session sandbox handles code execution, file operations and bash. He declares the built-in toolset on the agent in the Python SDK:

```python
agent = client.beta.agents.create(
    name="Meter Analyst",
    model="claude-opus-5-6",
    tools=[{"type": "agent_toolset_20260401"}],
)
```

He then starts a session with `client.beta.sessions.create()`, passing the agent and an `environment_id`. Built-in tools run inside that session's sandbox automatically.